# Briefing for a network team: an internal MCP server and a hosted agent

An application team wants a Claude Managed Agents agent (beta, on the Claude API and Claude Platform on AWS) to use a Model Context Protocol (MCP) server that only our network can reach. This briefing covers what that means for traffic.

**Why the MCP connector doesn't fit.** The connector opens its connection from Anthropic's side. It works only with a server that exposes an HTTP endpoint Anthropic can reach, either directly or through an MCP tunnel. Our server offers neither.

**What the team will do instead.** The worker process in their self-hosted sandbox becomes the MCP client, and the server's tools are declared on the agent as custom tools, meaning tools that our own code runs.

**Firewall impact.** The MCP server needs no inbound connectivity from outside our network.

**What Anthropic still receives.**

- the tool definitions declared on the agent
- the input of each call
- the result that the worker posts back

**How a call moves.** The model calls a wrapped tool the way it calls any other custom tool. The agent emits `agent.custom_tool_use`. If the call is allowed, the worker forwards it over its open MCP session to the server. The server's response then goes back as a `user.custom_tool_result` event.

**One setting to ask about.** Tools in the MCP toolset default to `always_ask`, but custom tools default to `always_allow`, and wrapped tools are custom tools. Ask the team to confirm that every wrapped tool carries its own `permission_policy`. The field is spelled `permissionPolicy` in Java and PHP, and `PermissionPolicy` in C# and Go.